On her first week as platform administrator at a publishing house, Lucía inherits a setup she didn't build. She wants to see which outside-key configurations her predecessor left in the company's Anthropic organization, and then look closely at one of them.

Two read endpoints in Anthropic's beta Organization API cover both steps. List External Keys returns the external key configs in the caller's organization:

```
GET /v1/organizations/external_keys
```

Get External Key retrieves a single external key config in the caller's organization by its ID:

```
GET /v1/organizations/external_keys/{external_key_id}
```

Lucía starts with the list to get the overall picture, then calls the second path with the `external_key_id` of the config that interests her. Both calls are scoped to the caller's organization, so they show her own organization's configs.